**Finding the current size and root hash of an Access Transparency log**

To learn how large an organization's Access Transparency transparency log (beta) is right now, and which root hash Anthropic has signed for it, a verifier fetches the newest signed checkpoint from the Compliance API. With curl and an organization-level Compliance Access Key that has the `read:compliance_activities` scope, the call looks like this:

```bash
curl --fail-with-body -sS \
  "https://api.anthropic.com/v1/compliance/transparency_log/checkpoint" \
  -H "x-api-key: $ANTHROPIC_COMPLIANCE_ACCESS_KEY" \
  -H "anthropic-version: 2026-10-21"
```

A parent-organization key must also pass the `organization_id` query parameter, naming one child organization. The endpoint being called is `GET /v1/compliance/transparency_log/checkpoint`.